`bedrock_entrypoint.py` in Anthropic's archived riv2025-long-horizon-coding-agent-demo posts comments on the GitHub issue when an agent session starts and again when it completes. The repository's LEARNINGS.md counts those comments as a working observability signal. It lists a second GitHub-side signal beside them: commits on the `agent-runtime` branch, which are pushed by a post-commit hook and by a periodic push loop. Both are marked as working in the file's observability summary.